Rate limits, the context window limit and the `max_tokens` value of a Claude API request can all be used up by output that is not the text response. That output is thinking tokens, which Claude generates when thinking is turned on. If `max_tokens` is 8,000 and 5,000 tokens go to thinking, those 5,000 come out of the 8,000. The context window counts them together with all input and output tokens.